A trade association collects sign-ups for an online workshop through a form on its own website. The web developer wants each submission to enroll the person in the call and return a link that she can show on the confirmation page.

Zoom calls such a person a registrant, added with `POST https://api.zoom.us/v2/meetings/{meetingId}/registrants` and the fields `email`, `first_name` and `last_name`. The example in the Zoom plugin's Meeting Automation guide (a partner-built Claude plugin in Anthropic's knowledge-work-plugins repository) also sends `custom_questions`, an array of `{ title, value }` objects. The response includes a `join_url` for that registrant, which is the link she needs.

```javascript
const response = await axios.post(
  `https://api.zoom.us/v2/meetings/${meetingId}/registrants`,
  {
    email: registrant.email,
    first_name: registrant.firstName,
    last_name: registrant.lastName,
    custom_questions: [
      { title: 'Company', value: registrant.company },
      { title: 'Role', value: registrant.role }
    ]
  },
  { headers: { 'Authorization': `Bearer ${accessToken}` }}
);
// Returns join_url for the registrant
return response.data;
```